**Q: Worst case, a Claude advisor never gets called and I'm no worse off than running the cheap model by itself. Correct?**

No, the worst case is lower than that. In the advisor pattern, a cheaper executor model runs the loop and consults a frontier model on hard decisions. It pays only when two conditions both hold: the capability gap between the two models is wide, and the executor actually consults.

The consult rate is the fragile variable. Lowering effort can drop a pairing from consulting on most tasks to consulting on almost none, and the pairing then scores below the executor running alone. Watch how often the executor consults whenever you change effort, and re-run your eval.